**Q: Our professor wrote a guide for our practice area. I take it the client-intake skill in the legal-clinic plugin uses her questions rather than its built-in ones?**

That's correct, provided the guide exists at the path where the skill looks. In Anthropic's claude-for-legal repository, `/legal-clinic:client-intake` tells Claude to check here:

```
~/.claude/plugins/config/claude-for-legal/legal-clinic/guides/<practice-area>.md
```

If a supervisor's guide is found, Claude is to use its intake questions, red flags and good-fit criteria instead of the generic defaults.

Timing matters because the path contains the practice area. When an intake starts before the client's problem has been routed to an area, the skill has Claude re-check for the guide after routing.